**Reading dashboards without API keys or integrations**

Someone who needs numbers from Amplitude or Mixpanel does not have to obtain API keys or set up an integration to get Claude's help. An existing logged-in browser session is enough, because Claude can navigate the analytics tool through that session and reach the dashboards and reports visible to the account holder. This way of working is called browser use, and it is how Claude in Chrome, the extension for users on paid plans, gets to the data.